**Fields on a Claude Tag Bundle Domain entry**

Ingrid, a data engineer, wants to copy a Claude Tag Bundle's allowed and blocked hosts into a reporting table each night. She needs to know what each entry carries so that she can plan her columns.

Her data comes from List Bundle Domains, a beta Claude API endpoint. A Bundle Domain is one item in the response's `data` array. In the documented example response, such an object has eight fields:

- `id`, such as `apr_01SvpyRQK3nN6eH9uhRA7n1q`
- `action`
- `bundle_id`
- `created_at`
- `match`
- `read_only`
- `type`, with the value `"bundle_domain"`
- `updated_at`

In that example, `action` and `match` are nested objects, `read_only` is `false`, and both timestamps read `2026-12-01T17:00:00Z`. Ingrid gives each of the eight fields a column and stores the two nested objects as JSON.